**Questions members ask before testing OAuth sign-in to a tunneled MCP server (Claude Enterprise)**

In Claude Enterprise, an MCP tunnel gives an MCP server a tunnel hostname that Claude calls, and an Owner (Owner or Primary Owner) adds a connector for that server. These questions come up when the server uses OAuth and someone has to prove that sign-in works.

*Where do I start the test?*
Open your own connector settings in claude.ai and connect the connector there. **Organization settings > Connectors** is where the Owner adds or removes the connector, which is a separate job.

*Does it matter which computer I use?*
Yes. The authorization endpoint is the sign-in URL of the authorization server (your identity provider), and your browser is what calls it. The device therefore has to reach that endpoint. If it is `https://sso.example.corp/authorize` on a corporate network, use a device that is on that network.

*Can my browser reach the sign-in page through the tunnel instead?*
No. A tunnel hostname accepts connections only from Claude, so a browser can't load one. The authorization endpoint must be public or on a corporate network that your device is on.

*What do I have to do during the test?*
Two things: sign in, and approve access. Once both are done, claude.ai shows the connector as connected.

*I did both, and it isn't connected. What now?*
Write down the symptom that you saw, and look for it among the sign-in troubleshooting entries for Claude Enterprise MCP tunnels.